A greenhouse-automation vendor suspects a former build server exposed its Admin API key. The developer's investigation script searches events for one key ID and finds none of the Admin API calls it expected.

The Compliance API's Activity Feed (`GET /v1/compliance/activities`) needs two queries, each narrowed on the client. With `activity_types[]=compliance_api_accessed`, it surfaces the key's Compliance API calls, though some of those leave no activity. Without that filter, it includes the key's Admin API calls, recorded under other activity types. In Python, with `filtered` and `unfiltered` holding the two result lists:

```python
compliance_calls = [a for a in filtered
    if a["actor"]["type"] == "api_actor"
    and a["actor"]["api_key_id"] == api_key_id]

admin_calls = [a for a in unfiltered
    if a["actor"]["type"] == "admin_api_key_actor"
    and a["actor"]["admin_api_key_id"] == admin_api_key_id]
```

The two variables differ: one key's `admin_api_key_id` and `api_key_id` carry different prefixes.